Does naming two hosts and two methods in one rule mean that a request needs all of them? A developer on a museum's ticketing team asks this while limiting what Claude can fetch. In the Claude Tag API (beta, Claude Enterprise organizations only), the rule is a domain entry, and its `match` object holds lists. A request matches when it fits at least one item in every list.

```json
{
  "hosts": ["tickets.example.com", "events.example.com"],
  "ports": [443],
  "methods": ["GET", "HEAD"],
  "path_patterns": ["^/docs/"]
}
```

A `GET` on port 443 to either host under `/docs/` fits, while a `POST` doesn't match this entry. `hosts` is required for allow and block entries alike, and `ports` takes numbers from 1 to 65,535. Ruby names the methods list `http_methods`. `path_patterns` is `pathPatterns` in Java and PHP, and `PathPatterns` in C# and Go.